Testing whether a National Provider Identifier (NPI) has the right format and a correct Luhn check digit does not require a request to the CMS registry. Claude can run that test locally and get the answer instantly, with no API call involved. In the NPI Registry connector, the tool responsible is `npi_validate`; retrieving the provider's actual record is handled separately by `npi_lookup`.